# Postmortem: a support bot that paid for Claude cache writes it never reused

**Setup.** A support bot on the Claude Messages API sent six blocks per request. Blocks 1 through 5 held a large, fixed system context. Block 6 held the current timestamp and the customer's message. The team enabled prompt caching by setting `cache_control` on block 6, making it the cache breakpoint.

**What went wrong.** Each request was charged for a new cache write, and none got a cache read.

**Root cause.** A cache entry is a hash of the whole prefix up to and including the breakpoint, so altering anything at or before that block changes the hash. The timestamp differed every time, and block 6 never matched. The system then searched backward through blocks 5, 4, 3, 2 and 1. Those blocks were unchanged, but no request had ever written an entry at any of them, so the search found nothing.

**First attempt at a fix.** The team removed the marker and switched to automatic caching, with a single field at the top level of the request:

```json
{ "cache_control": { "type": "ephemeral" } }
```

The result was the same. Automatic caching applies its breakpoint to the last cacheable block, which in this layout was still the one with the timestamp.

**Resolution.** An explicit `cache_control` went on block 5, the last block that stayed the same between requests. Subsequent requests read the cached prefix.

**Team rule adopted.** The breakpoint goes on the last block whose prefix is identical across all requests meant to share a cache. When timestamps, per-request context or the incoming message trail the prompt, that block is the end of the static prefix.